During long refactors, Aisha types her team's `/progress` command to peek at a dashboard, but nothing appears until Claude has finished, which defeats the purpose. The command belongs to a Claude Code mod and opens a pane with `$.ui.open`.

The delay is default behavior: a command typed while Claude is in the middle of a turn waits for that turn to end. To let the command run and open its pane while Claude is still working, the mod's author adds `immediate: true` at the point where the command is registered.

```javascript
on('session.start', async ($, e, next) => {
  await $.command.register({ name: 'progress', description: 'Show progress', immediate: true })
  return next(e)
})
```

The setting belongs to the command registration, not to the `$.ui.open` call.